A bank statement has to cover the bank side of the month-end close when the ledger offers no bank balances. Anthropic's small-business plugin meets this case with MYOB, a ledger that provides the profit and loss report (P&L) along with accounts receivable and accounts payable (AR/AP) balances but nothing on bank balances. The rule belongs to the plugin's `month-end-prep` skill, whose `reference/v2_sources.md` file maps MYOB.